**What does an `encryption` entry in `failed_checks` point to?**

*Attaching our Google Cloud Storage bucket to a workspace through the Claude Admin API gives a 400. `error.details.error_code` is `storage_verification_failed`, and `error.details.failed_checks` has an `encryption` check. This is Enterprise Frontier Safeguards (beta) with customer-owned storage.*

That combination means the bucket's default encryption key is no longer the key it had when you activated the bucket. Anthropic compares the two on each attach. To recover, set the key back by applying again from the same folder with the same values, and check that the plan destroys nothing. Then repeat the attach request. Leave the other key enabled, because objects written under it stay encrypted with it.